**Options of `BetaAbstractComputerToolset20260801`**

`BetaAbstractComputerToolset20260801`, the beta computer toolset class in the Claude Python and TypeScript SDKs, takes `configs`, `confirm`, and `tool_configs` (`toolConfigs` in TypeScript). You pass them the same way as for the browser toolset class. It has no URL policy, no file policy, and no state report, because those are browser-only. Here `MyDesktop` is your Python subclass, `display` your desktop wrapper, and `ask_user` your function that asks a person:

```python
desktop = MyDesktop(
    display,
    confirm=lambda context: ask_user(f'Allow the "{context.member}" tool?'),
)
```